`InstantCompactingChatSession.chat()`, a Python method in the Claude Cookbook's session memory compaction recipe (published January 16, 2026), measures the conversation after every reply from `client.messages.create` in the Anthropic SDK. It adds three usage figures: `input_tokens`, `cache_read_input_tokens` and `output_tokens`. Tokens read from the prompt cache are included because they still count toward the context. The cache field is read defensively, so a missing or empty value becomes 0.

```python
cache_read = getattr(response.usage, "cache_read_input_tokens", 0) or 0
total_input = response.usage.input_tokens + cache_read
self.current_context_window_tokens = total_input + response.usage.output_tokens
```